When a prospect's statements need to become a summary, an analyst handoff and a what-to-expect memo, the skill for the job in Claude for Financial Advisors is `/prospect-intake`. An advisor using this Anthropic plugin for the first time has a different need: telling it about the firm, priorities and tech stack, connecting tools and seeing a sample demo. That guided setup is handled by `/onboarding`.